**My notes say to add `[1m]` to my Opus 4.7 deployment name on Microsoft Foundry or Claude Code caps me at 200K. Still true?**

That was true before Claude Code v2.1.287. On those earlier versions, the Fable models and Opus 4.7 and later needed the `[1m]` suffix on Microsoft Foundry and ran with a 200K context window by default without it.

Today these models run with the 1M token context window by default on Microsoft Foundry:

- Fable models
- Sonnet 5 and later
- Haiku 5.5
- Opus 4.7 and later

You can omit `[1m]` for them as long as Claude Code can match the deployment name to its model. Name the deployment with its model ID, or map it using `modelOverrides` in `settings.json`. Opus 4.6 and Sonnet 4.6 still need the suffix to reach 1M.